**Wanting less thinking for simple questions**

Short lookups do not need deep reasoning, so a developer using Claude Sonnet 5.6, Claude Opus 5.5 or Claude Opus 5.6 through the Claude API may look for an off switch. None exists on these three models. Two attempts fail with a 400: sending `thinking: { type: "disabled" }`, at any effort level, and sending a thinking budget. The depth of thinking can still be changed, and the parameter for doing so is `output_config.effort`. In a TypeScript `client.messages.create` call it looks like this:

```typescript
output_config: { effort: "low" },
```